Ingrid runs endpoint management for a shipping company. Staff use Claude Desktop with a self-hosted LLM gateway and sign in with their work accounts. She has to choose between opening the sign-in in the employee's normal web browser and handing it to the operating system's Microsoft sign-in component.

In Claude Desktop on third-party (3P), the `inferenceIdpAuthFlow` configuration key makes that choice. It is an enum, available since version 2.7032.0, that sets how the identity-provider sign-in runs:

- `browser` opens the system browser and is the default.
- `broker` uses the OS Microsoft Entra broker. It needs Microsoft Entra ID and does not work on Linux.

If the system browser suits her, Ingrid can leave the key unset. To use the broker, she sets:

```json
{
  "inferenceIdpAuthFlow": "broker"
}
```

The identity provider itself is described in the separate `inferenceIdpOidc` object.